"A field guide to Claude Fable 5" (claude.com, July 6, 2026) describes 4 ways its author breaks down a problem brought to Claude. Known Knowns are essentially what is in the prompt, the things the agent is told the user wants. Known Unknowns are matters the user hasn't figured out yet and is aware of not having figured out. Unknown Knowns are so obvious that the user would never write them down but would recognize them on sight. Unknown Unknowns are what the user hasn't considered at all, including how good something can be.